Each night an agent at a dental supply distributor operates an old desktop ordering program the way a clerk would, copying backorders from one window to another. It runs on Amazon Bedrock with Claude Opus 5.5. When the developer changes only the model to Claude Opus 5.6, requests are refused with a 400 error.

The agent relies on computer use, and its requests declare the `computer_20251124` tool. Claude Opus 5.5 accepts that tool on Amazon Bedrock, but Claude Opus 5.6 returns a 400 error for it. On Amazon Bedrock, computer use with Claude Opus 5.6 requires the `computer_toolset_20260801` toolset.

The repair has two parts. The developer replaces `computer_20251124` with `computer_toolset_20260801` in the request, and also updates the agent loop, the application code that handles the model's computer use calls.